Lin wrote a fix for Anthropic's Terraform provider, and her employment contract gives her employer rights to the intellectual property she creates, including this fix. She wonders whether she can contribute it under her own signature.

Section 4, "Legal Entitlement," of the Anthropic Terraform project's Individual Contributor License Agreement (CLA) v2.2 has each contributor represent that they are legally entitled to grant the license. When an employer has rights to intellectual property that includes the contributions, the contributor also represents that one of three things is true:

- they have received permission to make contributions on behalf of that employer;
- the employer has waived such rights for the contributions to Anthropic, PBC;
- the employer has executed a separate Corporate CLA with Anthropic, PBC.

Lin needs one of these in place for her representation to be accurate.